**Applied the wrong change with Toffu. Can I roll it back?**

You can if you act within 24 hours. Toffu, the marketing plugin on the Claude marketplace, has a tool called undo_change that reverts an applied change inside that window. An applied change is a stored proposal that has been run with apply_change or apply_write. The listing describes undo_change as working within 24 hours, so a mistake noticed two days later falls outside what the tool covers. A change that has only been proposed needs no rollback in the ad account, because Toffu's propose_* tools store the change and return a preview without anything reaching the account.